`attribution.commit` and `attribution.pr` set the attribution text that Claude Code adds to git commits and pull requests. As soon as either is set, Claude Code ignores the deprecated `includeCoAuthoredBy` setting, and the sub-key left unset gets its default text. In this file, the commit trailer uses the default text despite the older key:

```json
{
  "includeCoAuthoredBy": false,
  "attribution": {
    "pr": ""
  }
}
```